**Q: We have an older Claude agent built on `computer_20251124`. Is it dead now that a toolset exists? And how do I recognize that style in our code?**

It keeps working on the models and platforms that offer it. Some newer models reject it, though: Claude Opus 5.6 and Claude Sonnet 5.6 return a 400 for it.

Four traits identify this earlier Claude API computer use tool:

- The request uses the beta `computer-use-2025-11-24`.
- The `tools` entry has `name: "computer"`.
- The entry gives the screen size through `display_width_px` and `display_height_px`.
- The requested action arrives in `input.action`.

By comparison, the current `computer_toolset_20260801` has no beta header, no `name` and no display dimensions, and each action is its own member tool.